Motley AI is a plugin listed in the Claude marketplace. It lets users query their business data through a semantic layer, which in Motley's case is a set of shared metric definitions placed over a connected business database, together with dimensions and table relationships. Beyond answering queries, the plugin lets users build dashboards, reports and automations from live data.